A solutions consultant has a demo tomorrow with four attendees, plus several more customer meetings over the following days. Two skills in the Common Room plugin cover his situation.

For tomorrow, `call-prep` responds to "Prep me for my call with [company]" with a company snapshot, per-attendee profiles, signal highlights, tailored talking points, likely objections and a recommended call outcome. It prioritizes Gong/call recording activity. Afterwards, "log my call with [company]" has it log activities, an account note and role tags from the transcript or from his notes.

For the wider view, `weekly-prep-brief` responds to "prepare my week." It covers every external call in the next 7 days and gives a company snapshot, attendee profiles, signals and recommended objectives for each meeting.